Two nurses have just moved in together in Eindhoven, and their shared household now uses a different amount of energy than either of them did alone. One wants to know which company would cost the least for that usage. The other is unsure whether changing supplier is sensible for them at all.

The Overstappen.nl plugin in the Claude marketplace addresses both questions. Its listing, written in Dutch, says that users can ask for the cheapest energy supplier for their own consumption or receive personal switching advice, "allemaal zonder de chat te verlaten", meaning all without leaving the chat.

The first nurse can therefore ask which supplier is cheapest for their consumption, and the second can ask for switching advice suited to them. By the listing's account, both requests are handled inside the conversation with Claude. The plugin's marketplace page has an "Add to Claude" link for adding it.